A scheduler in Honolulu asks Claude late in the afternoon what is on her calendar today and gets tomorrow's events. She has started typing her time zone into every request.

One extra permission in the Microsoft 365 connector for Claude Desktop addresses this. `MailboxSettings.Read` lets Claude read the member's mailbox time zone, so that dates in requests follow the member's local time rather than UTC. It is not one of the eight **Default** permissions, so it is unselected when the card is first opened. An administrator opens the **Microsoft 365** card under **Integrations** on the Claude for Government Config page, selects `MailboxSettings.Read` under **Access**, and saves. The same permission has to be added and approved as a Microsoft Graph delegated permission on the Microsoft Entra app registration.